**`EnterWorktree` in the TypeScript Agent SDK**

`EnterWorktree` creates a temporary git worktree and enters it so that work happens in isolation. When `path` is supplied, the tool switches into an existing worktree and creates nothing new. Both fields are optional strings, but `name` and `path` are mutually exclusive, so one call carries at most one of them.

```typescript
type EnterWorktreeInput = {
  name?: string;
  path?: string;
};
```